An engineer on a trip-planning chatbot has found two places where the app rewrites what it already sent to Claude Sonnet 5.5. One stamps the current time into the system prompt for no real reason. The other shortens long conversations, which the product depends on. She wonders whether both should simply be deleted.

Claude Sonnet 5.5 has preserved thinking, meaning the Claude API checks that the conversation before each replayed `thinking` block is unchanged, and reasoning after an edit is dropped or the request fails. The two edits get different treatment. An accidental edit, like the timestamp, is removed outright. A deliberate edit, like the shortening, is replaced by its append-only form, which changes nothing already sent. Where a deliberate edit has no append-only form yet, she measures its effect and then decides what to do with it.